Twenty-four hours without alcohol before each dosing session starts, continuing until the final pharmacokinetic (PK) and/or pharmacodynamic sample has been collected, is one sample restriction for trial participants. A parallel one covers caffeine- or xanthine-containing products such as coffee, tea, cola drinks and chocolate, with the same end point but with the number of hours left for the protocol writer to set. Both are example text, meant to be customized, in Section 5.3 Lifestyle Considerations of the NIH-FDA Phase 2/3 protocol template in Anthropic's anthropics/healthcare clinical-trial-protocol skill.